**What's the syntax for passing several values to one filter on the Compliance API activities endpoint?**

Repeat the parameter once per value, with array brackets in its name. The Activity Feed has three repeatable filters: `activity_types[]`, `actor_ids[]`, and `organization_ids[]`.

```bash
curl --fail-with-body -sS -G \
  "https://api.anthropic.com/v1/compliance/activities" \
  --data-urlencode "activity_types[]=claude_chat_created" \
  --data-urlencode "activity_types[]=claude_file_uploaded" \
  -H "x-api-key: $ANTHROPIC_COMPLIANCE_ACCESS_KEY" \
  -H "anthropic-version: 2026-10-21"
```

Be careful with `organization_ids[]`: a request that filters on it does not return activities that belong to an account. To read one organization's sign-ins and sign-outs, call the feed with a key restricted to that organization rather than relying on this filter.